**Q: I've been treating `expires_in_seconds` on Claude Files API uploads as a promise that the file is wiped at that moment. Is that a safe reading?**

It isn't. Files API expiry is not a guaranteed-deletion control, so don't describe it or design around it as one.

What you can count on is narrower. The `expires_in_seconds` upload parameter sets when a file expires, from 1 hour to 90 days after upload, and a Messages API request that references an expired file fails. Before relying on expiry for data handling, read up on the Files API's file expiration behavior in detail. Deleting a file is a separate, free operation, which the TypeScript SDK exposes as `client.files.delete`, called with the file's ID.